Swagger Core (OpenAPI 3) supplies two annotations that the Claude Java SDK accepts on schema classes for structured outputs: `@Schema` and `@ArraySchema`. They express constraints tied to a particular type.

```java
import io.swagger.v3.oas.annotations.media.ArraySchema;
import io.swagger.v3.oas.annotations.media.Schema;

static class Article {
    @ArraySchema(minItems = 1)
    public List<String> authors;

    public String title;

    @Schema(format = "date")
    public String publicationDate;
}
```

Here `authors` gets a minimum of one item and `publicationDate` gets the `date` format. The SDK's local validation rejects unsupported constraint keywords but leaves their values unchecked.